A developer who wants Zoom events sent to an endpoint can either set up the subscription through a web portal or manage it from code. For setup, the recommended route is the Zoom Marketplace portal; for programmatic management, the route is the Webhook Subscriptions API. This split comes from the subscriptions reference in the webhooks skill of the Zoom plugin, a partner-built plugin in Anthropic's knowledge-work-plugins repository.